**Q: With MCP client credentials, whose identity is the client using? Do I borrow some user's login?**

No user login is involved. Under the OAuth Client Credentials extension for the Model Context Protocol (MCP), the client authenticates with application-level credentials rather than credentials delegated by a user. These come in two forms: a client ID with a secret, or a signed JWT assertion (a token that the client signs with its private key). The client presents that proof directly to the authorization server, the service that issues access tokens. The authorization server then issues an access token without a browser redirect or any user interaction, and the client sends that token with its requests to the MCP server.